**We deploy Claude on several clouds. Does Agent Skills behave the same everywhere?** *AWS and Google Cloud today, with Microsoft Foundry possibly next quarter.*

Agent Skills has stable status on four platforms: the Claude API, Claude Platform on AWS, Claude Models on Google Cloud (Anthropic managed), and Microsoft Foundry. Confirm that your AWS and Google Cloud setups are those specific offerings.

Foundry comes with two conditions to plan around. Skills work there only on Hosted on Anthropic deployments. In addition, the skill version download endpoint is not supported on Foundry:

```
GET /v1/skills/{skill_id}/versions/{version}/content
```

Any tooling of yours that downloads a Skill version through that endpoint won't carry over to Foundry.